An audit key built only for viewing user content stays unable to remove it, by design of the Claude Compliance API. Viewing is granted by either of two scopes (permissions on a key), `read:compliance_user_data` and `read:org_audit`. Neither one authorizes a `DELETE` on chats, files, projects or code artifacts, and attempting one returns a 403 `permission_error`. The remedy is a replacement Compliance Access Key, created with a separate scope selected: `delete:compliance_user_data`.